**Q: Am I right that `ALLOWED_AGENT_IDS` in the Managed Agents TypeScript MCP server also covers the session tools, and not just the agent list?**

Yes. In the `managed-agents/mcp-server-typescript` quickstart of anthropics/claude-quickstarts, `ALLOWED_AGENT_IDS` is a comma-separated list of agent IDs. When it is set, `list_agents` returns only those agents, `get_agent` and `create_session` refuse anything else, and every tool that takes a `session_id` first checks that the session belongs to one of the listed agents. The check lives in `src/scope.ts`, together with ID validation, and every tool goes through it. The README says to set it before you deploy, because the HTTP bearer token otherwise reaches every agent in the workspace.